**Question:** I assumed the Claude token counter just adds up every message I pass it, summaries and old turns alike. Is its number meaningless for a conversation that has already been compacted?

**Answer:** No, the number is the one you want. The token counting endpoint, `/v1/messages/count_tokens`, applies the `compaction` blocks that are already in your prompt. Those blocks are the summaries produced by threshold compaction, a beta Messages API feature (header `compact-2026-01-12`). The result is therefore your effective token count after previous compactions.

The endpoint only works with summaries that exist. It does not trigger new compactions, so a counting call never produces a fresh summary, even for a long conversation. It reports where you stand now, given the compactions that have already happened.